At a mapping startup, platform engineer Ibrahim reaches Claude through Google Cloud (Anthropic managed). He wants to check the details of one stored file, and he can't work out where his project ID and workspace ID belong or which credential to send.

For the Files API's Get File Metadata call on Google Cloud (Anthropic managed), both IDs are part of the URL, and the bearer token is an access token printed by gcloud:

```bash
curl https://claude.googleapis.com/v1/projects/$ANTHROPIC_GOOGLE_CLOUD_PROJECT/locations/global/workspaces/$ANTHROPIC_GOOGLE_CLOUD_WORKSPACE_ID/invoke/v1/files/$FILE_ID \
    -H 'anthropic-version: 2026-10-21' \
    -H "Authorization: Bearer $(gcloud auth application-default print-access-token)"
```

The host is `claude.googleapis.com`. The path runs through the project, then `locations/global`, then the workspace, and after `invoke` it ends with the usual `/v1/files/$FILE_ID`. The shell runs `gcloud auth application-default print-access-token` and places its output in the `Authorization` header. Ibrahim receives a `FileMetadata` object describing the file.